**Q: I added the Claude job, commented @claude on an issue, and nothing happened. Shouldn't mentions work as soon as the job exists?**

Mention-driven triggers in Claude Code for GitLab CI/CD (beta) are optional and need their own setup. The job definition is one step, and connecting comments to it is another:

1. Add a project webhook for "Comments (notes)" that points to your event listener.
2. Have the listener call GitLab's pipeline trigger API when a comment contains `@claude`, passing variables like `AI_FLOW_INPUT` and `AI_FLOW_CONTEXT`.

Also adjust the job's `rules` in `.gitlab-ci.yml` to fit web/API triggers. Without mentions, you can still run the job manually from **CI/CD** → **Pipelines** or trigger it from a merge request.